**I allowed the first of several pending tool calls in my Managed Agents session and figured that would cover the rest. It didn't. Did I miss a flag?**

There's nothing missing except the other confirmations. Claude Managed Agents expects one response per tool-use event that carries `evaluated_permission === 'ask'`. A `user.tool_confirmation` names a single call through `tool_use_id`, which holds that event's `event.id` (typically `sevt_...`). If four events came in marked `ask`, you owe four confirmations, each with its own ID and its own `'allow'` or `'deny'` result. This applies to `agent.tool_use`, `agent.mcp_tool_use` and `agent.custom_tool_use` events alike. The easiest way to get it right is to answer each such event as your stream loop encounters it, and to skip events whose `evaluated_permission` is anything else.